**Current Claude API token prices: where?**

*I need numbers for a cost estimate and don't trust the figures I remember.*

The Pricing page on platform.claude.com publishes current Claude API pricing per million tokens, for input and for output. You can pull it as Markdown, because docs URLs ending in `.md` return that format:

```bash
curl https://platform.claude.com/docs/en/about-claude/pricing.md
```

If the Claude Platform docs MCP server is connected in your session, its `search_docs` and `get_doc` tools are the recommended way to read the docs, with `curl` or a web fetch tool as the fallback. For your estimate, take both the input and the output price from the page.